**Q: On Bedrock I write `anthropic.claude-opus-5-5`. Cloud providers all want that prefix, so I should use it for token counting on Google Cloud too?**

The prefix belongs to the Amazon Bedrock example. For Claude's Token Count API (beta Messages API) on Google Cloud (Google managed), Anthropic's example puts the plain ID for Claude Opus 5.5 in the request body.

Google Cloud (Google managed):

```json
"model": "claude-opus-5-5"
```

Amazon Bedrock:

```json
"model": "anthropic.claude-opus-5-5"
```

The examples for Claude Platform on AWS, Google Cloud (Anthropic managed) and Microsoft Foundry also use the unprefixed `claude-opus-5-5`. If you copy a Bedrock request body over to the Google managed `count-tokens:rawPredict` URL, change the `model` value by dropping `anthropic.` from the front.